The Claude Enterprise security center is guidance, not a guarantee. Its checks compare an organization's settings with Anthropic's recommended configuration, and neither the page nor the PDF report downloaded from it is a security certification. Results that Claude checks automatically carry labels separate from those on controls that were confirmed manually.